Claude API credentials go unused, `profile` and `organization_id` are both refused, and the set of available resources shrinks: this is how the beta Anthropic Terraform provider behaves on two of its cloud targets. It relies on the cloud's credentials there. The two targets are Claude Platform on AWS and Claude Models on Google Cloud (Anthropic managed), and a provider block selects them with one of these lines:

```hcl
platform = "aws"          # Claude Platform on AWS
```

```hcl
platform = "google_cloud" # Claude Models on Google Cloud (Anthropic managed)
```